Prospects keep ignoring the emails of a man who runs a pest control business, even though each one ends by offering to discuss their needs. The Slop Test in the outreach-composer skill of Anthropic's small-business plugin, which Claude is told to apply to every draft, points to the ending. Every message needs exactly one ask, and it should be small. The file contrasts two versions:

```
Bad:  Let me know if you'd like to explore how we might be able to help
      with your facilities needs.

Good: Worth a 10-minute call Thursday?
```

Its reasoning is that a vague ask gets a vague non-response, while a specific small ask gets a yes or a no, and both answers are useful.